Function invocation against Claude is not limited to one route in C#. Besides tool use over the Messages API, Anthropic's official C# SDK for the Claude API integrates with Microsoft.Extensions.AI, and that integration, which supports function invocation, is built on `IChatClient`. A C# team that also plans to use Managed Agents finds support for it in the same SDK, with the condition that Managed Agents support is in beta.